**Q: Changed only the model name from Haiku 4.5 to `claude-haiku-5-5` and now I get 400s. What should I look for in my requests?**

Anthropic warns that code written for Claude Haiku 4.5 can break on Claude Haiku 5.5, and it names five request features that can return a 400 error:

- manual extended thinking, set with `budget_tokens`
- `temperature`
- `top_p`
- `top_k`
- assistant message prefill, where the request supplies the opening of the assistant's reply

Search your request-building code for each of these. For thinking, Claude Haiku 5.5 has adaptive thinking, which is on by default and works with the effort parameter. Check for `computer_20250124` too, because it returns a 400 error on Claude Haiku 5.5.